Support tickets for an estate-sale pricing app describe the same freeze: a seller cancels the helper that researches antique clocks, and the final price sheet never appears. The developer added a retry timer that only re-reads the status, which changes nothing.

This is expected behavior in Claude Managed Agents (beta). A child thread, where a helper agent works, normally sends the primary thread's agent a report when its turn ends. A child stopped by `user.interrupt` does not send that report. While the primary thread's agent waits on that child, it does not start another turn until something else reaches it.

Two examples of such input are a `user.message` event and a report from another thread. If no other helper is still due to report, the app should follow the interrupt with a `user.message`, for instance one telling the agent to finish without the clocks.